# How to get a Claude plugin ready for Anthropic's directory

These steps assume you have a Claude plugin, a folder that packages skills, MCP connectors, commands, or agents, and that it already has its manifest at `.claude-plugin/plugin.json`. The example folder is `expense-reports`.

**1. Write `README.md` in the plugin folder.** The directory asks for at least 40 words, and anything inside a code block is excluded from the count. Write for someone who is deciding whether to add the plugin, because the directory displays this file as the listing's description. Cover three points: what the plugin does, how to use it, and what data it sends.

**2. Declare a license.** Either place a `LICENSE` file in the plugin folder or set `license` in `plugin.json`, for example `"license": "MIT"`. One of the two is enough. Validation blocks a plugin that has neither.

**3. Test and validate with Claude Code.** Install Claude Code if you haven't. From the folder that contains `expense-reports`, load the working copy in a session to try it, then check it for syntax and schema errors:

```bash
claude --plugin-dir ./expense-reports
claude plugin validate ./expense-reports
```

The validate command does not run the directory's own README, license, and name checks. Those run when you select **Validate** in the developer portal, so a passing command does not confirm steps 1 and 2.

**4. Push the folder to GitHub.** The directory reads plugins from repositories on github.com, so the plugin has to live in one. Make that repository public before the listing goes live.